**Sign-in, sign-out, and auditing for the local Microsoft 365 connector**

Administrators who deploy the local Microsoft 365 connector, the on-device option for Claude Desktop on third-party inference, have several areas to manage. They are able to audit the connector's tool calls. A review of token storage and sign-out should include the `continuousAccessEvaluation` setting. The way users sign in is selected with `microsoftAuthBroker`.